# Migration notes: moving a streaming client from Python to C#

These notes cover a client that uses the SDK helper for message threads, the Messages API beta (header `message-threads-2026-08-12`) that lets each turn send only new messages. The helper object is `thread` in both languages.

**Starting the stream.** Python calls `thread.stream(...)`, as do TypeScript and Ruby. C# calls `thread.SendStreaming(...)`, and the request does not go out until the code begins reading the stream. Calling the method and never enumerating the result sends nothing.

**Getting the finished response.** Python asks the stream:

```python
with thread.stream(...) as stream:
    message = stream.get_final_message()
```

C# asks the thread, through `thread.LastMessage`. That property has a gap: after a refusal it still contains the previous turn's response, or nothing if the refused turn was the first. The C# code has to pick up the refusal from the stream's events.

**Stopping early.** The helper records a response when the stream reaches `message_stop`, so both versions normally read to the end. A stream abandoned earlier must be ended, which frees the thread for its next turn. Python ends it by leaving the `with` block. C# disposes of the enumerator, and exiting `await foreach` does so.

**Structured output.** In both SDKs the output format is supplied when the helper is created, and no later turn can replace it. Python obtains the parsed result with `thread.parse(...)`. C# creates the helper with a type argument:

```csharp
client.Beta.Messages.Thread<T>(...)
```

The type that stands in for `T` therefore has to be chosen before the first turn.